A startup's operations lead, who is not a lawyer, wants a yes or no on whether the team's device is too obvious to protect. The `/ip-legal:invention-intake` skill in Anthropic's claude-for-legal repository will not give that answer. Its Screen 2, obviousness flags, asks whether a person of ordinary skill in the art (POSA) would have arrived at the combination based on what is known. The skill states that this is a screen and not a § 103 analysis. It tells Claude to flag issues for further investigation and never to conclude either obviousness or non-obviousness. What the operations lead receives is a per-screen verdict with brief reasoning. The skill is a first-pass screen that does no prior-art search, and it leaves uncertain questions to a registered patent attorney or agent.